**Postmortem: Three Weeks of Prompt Tuning That Shipped Nothing**

*Summary.* A team using the Claude API to classify product reviews ran a hillclimb, meaning repeated rounds of changing a prompt and keeping whichever version scored higher on an eval. The score rose steadily, yet the final prompt did no better on real reviews.

*What happened.* In the first round, a much shorter prompt beat the carefully written baseline by a wide margin. The team treated this as a discovery. The actual cause was a grader bug, found only after the last round.

*Why it went unnoticed.* A broken eval does not look broken. It reports scores that seem as firm as those of a sound one while favoring the wrong model, prompt or configuration. Each hillclimb round then multiplied the error, because the thing being improved was an artifact of the eval.

*Missed signals.*

1. The first-round surprise should have prompted an audit. The most surprising eval results usually trace back to a fault in the eval and not to a fact about the model. An hour of auditing at the outset routinely saves days of chasing differences that do not exist.
2. The team judged the grader by its README. Health checks need to be made against the eval's actual code, config and data.

*Changes adopted.*

- Every audit opens by establishing that the eval runs at all, through an end-to-end run on a handful of cases or a recent results file.
- The eval health checklist, which covers cases, scaffolding, metrics, scoring and signal, is run once more at two fixed points: ahead of the first full paid pass, and ahead of round 1 of any hillclimb.